The Agentforce ADLC plugin in the Claude marketplace includes four agents. `adlc-author` writes Agentforce Agent Script (`.agent`) files from requirements. `adlc-engineer` is a platform engineer that scaffolds Flow/Apex metadata and deploys agent bundles. `adlc-orchestrator` is a plan-mode orchestrator for the Agent Development Life Cycle (ADLC). `adlc-qa` tests Agentforce agents and optimizes them based on session trace analysis.